**Choosing a config file from a command argument**

A deployment command in a Claude Code plugin can select its settings according to the environment the user names. The technique is to embed the positional argument in the file name itself, so the reference is built when the command is used:

```markdown
@${CLAUDE_PLUGIN_ROOT}/config/$1-deploy.json
```

In this path, `@` marks a file reference, `${CLAUDE_PLUGIN_ROOT}` gives a portable path to the plugin's files, and `$1` holds the environment. Anthropic's plugin-dev command-development skill lists "Dynamic config file loading" as a key feature of this pattern, which it titles "Configuration-Driven Deployment".